A request refused by Claude Fable 5.2 (`claude-fable-5-2`) just stops unless the developer has opted in to something more. Opting in lets another model handle a policy decline within that same call. This mechanism is called server-side refusal fallbacks, a beta set through the Go SDK's `Fallbacks` parameter, and including it by default is recommended for `claude-fable-5-2` code. Documented availability covers only the Claude API and Claude Models on Google Cloud (Anthropic managed).